**Which requests can skip `anthropic-beta`?**

A developer building on Claude Managed Agents adds a beta header to calls for resources such as agents and sessions:

```
anthropic-beta: managed-agents-2026-04-01
```

Uploading a file or creating a skill does not call for it. Requests to `/v1/files` and `/v1/skills` can omit `anthropic-beta` altogether, because those paths belong to the Claude Files API and the Claude Skills API, which have both left beta.